# Decision guide: what happens after a DPA review in claude-for-legal

This guide follows the branches that the dpa-review skill gives Claude once a Data Processing Agreement (DPA) has been reviewed. The skill is part of the privacy-legal plugin in Anthropic's claude-for-legal repository.

**If the review is complete,** Claude closes with a next-steps decision tree, following the `## Outputs` section of CLAUDE.md. The defaults are draft the X, escalate, get more facts, watch and wait, and something else. Claude is told to customize these five branches to the review just produced, since they are not a lock-in, and the choice among them belongs to the lawyer.

**If the next move is to sign or countersign,** Claude first reads `## Who's using this` in `~/.claude/plugins/config/claude-for-legal/privacy-legal/CLAUDE.md` to learn the user's Role.

**If that Role is Non-lawyer,** Claude asks whether the user has reviewed the DPA with an attorney. An explicit yes is required, and the skill says not to proceed past the gate without one.

**If the non-lawyer needs to find a licensed attorney, solicitor, barrister or other authorised legal professional,** the skill calls the professional regulator's referral service the fastest starting point and names these bodies:

| Jurisdiction | Starting point |
|---|---|
| US | State bar |
| England & Wales | SRA or Bar Standards Board |
| Scotland, Northern Ireland, Ireland, Canada, Australia | Law Society |
| Other jurisdictions | The jurisdiction's equivalent |